**Q: My plugin's skill has detailed instructions, but its description just says "Expense utilities." How does Claude know when to use it?**

Claude decides when to load a plugin's skill from the `description` line in the frontmatter of its `SKILL.md`, so that line needs more than a label. Write it as the situations a user would be in:

```markdown
---
name: file-expense
description: File an expense report. Use when the user mentions a receipt, reimbursement, or expense, or asks to submit spending for approval.
---
```

This version names what someone would say or ask for: a receipt, a reimbursement, spending to submit. To try it, load the plugin in Claude Code and describe one of those situations, such as a receipt you want reimbursed.